**In progress** is a status in Claude Platform's Verification Portal that tells you the cloud account is linked while Anthropic continues to share your existing user profiles with it. The only action is to wait. A related status, **Taking longer than expected**, also describes a linked account, but one where the profile sharing has stalled. Should that second status remain, get in touch with your account team or Anthropic support.